**`ClaudeAgentOptions` (Python)**

`ClaudeAgentOptions` is the options type in the Python Claude Agent SDK. It was called `ClaudeCodeOptions` in the Claude Code SDK, and the rename is one of the breaking changes in v0.1.0. Migrated code imports it from `claude_agent_sdk` and constructs it under the new name. The example sets a model and a permission mode with the same keyword arguments that the old type received.

```python
from claude_agent_sdk import query, ClaudeAgentOptions

options = ClaudeAgentOptions(model="claude-opus-4-7", permission_mode="acceptEdits")
```